For news from Taiwan's CNA (中央社), Claude has four tools available once the relevant marketplace connector is added. Two carry "latest" in their names, `cna-news-latest-category` and `cna-news-latest-newslist`, and the other two are `cna-news-qsearch` and `cna-news-single`. All four belong to 中央社新聞 CNA TAIWAN NEWS, a Claude connector that requires an active account.